# Choosing verdict timeouts for Inference hooks

With Inference hooks, a Claude Enterprise organization has its AI security server return an allow or deny verdict before Claude processes prompts, tool calls and, in beta, files. Two separate timeouts limit how long Anthropic waits.

| Setting | Range | Default | Location |
| --- | --- | --- | --- |
| **Prompt verdict timeout (ms)** | 1 to 10,000ms | 5,000ms | Under **Check prompts and tool calls**, or under **Failure handling** if that switch isn't shown |
| **File verdict timeout (ms)** | 1 to 10,000ms | 10,000ms | Under **Check files** |

**Which prompt value should you pick?** Choose the lowest number your server can reliably meet. The budget spans the whole exchange, and a late verdict is treated as an unreachable server.

**What does a timeout lead to?** That depends on **Mode** under **Failure handling**. A newly saved endpoint starts with **Allow the request** and 5,000ms, so a slow prompt verdict initially lets the request proceed without inspection. **Block the request** stops inference in that case.

**Does the prompt timeout matter when prompt checking is off?** Yes. **Test connection** uses it, and so do the recovery checks that follow a circuit breaker trip. For that reason it stays editable while **Check prompts and tool calls** is off.

**What does the file timeout include?** It covers the entire exchange, including the time spent sending the file frame (the request about the file). A slower answer counts as unreachable here too. You can set it before enabling **Check files**, along with **Largest file size (MB)**, a whole number from 1 to 30 that defaults to 30, where 1 MB is 1,048,576 bytes.

**When is a change stored?** Selecting a **Mode** option saves it immediately. An edited timeout needs **Save changes**.